**My understanding is that Claude Cowork finishes a whole multi-step job and points back to where its material came from. Have I got that right?**

That matches Anthropic's description from June 5, 2026. Claude Cowork, the company's knowledge work agent in the Claude desktop app, carries multi-step tasks through to real deliverables instead of stopping at an answer in a conversation. The results come with citations, and those citations lead back to the actual files and messages involved. Both parts of your understanding hold, then: the task is taken through its steps to a finished piece of work, and that work cites the specific files and messages behind it.